A member who is unsure whether their organization has its own rules for using Claude on a Team or Enterprise plan has a specific person to ask. Organizations on these Claude for Work plans may maintain internal usage policies. Guidance about them comes from the Primary Owner, whom the organization designates as the manager of members' accounts and data.